**What does my app get back when someone who isn't a tester tries Sign in with Claude before we've published?**

Your app receives `access_denied` if the person returns to it. A new Sign in with Claude OAuth app (beta) starts in testing, a state in which only people on its **Test users** list can sign in. Anyone else is shown a message saying that the app is in testing, and the `access_denied` result reaches your app only if they come back afterward. If you see it during testing, check whether that person's Claude account email address is listed under **Test users** on the app's **Settings** tab in the Claude Console.